SEP-1034, the Model Context Protocol (MCP) proposal created on 2025-07-22, described its addition of default values to elicitation schemas as fully backward compatible, with no breaking changes. Elicitation is the feature through which tools request information from users on demand. The proposal added `default` to `StringSchema`, `NumberSchema` and `EnumSchema` as an optional field, and it stated that existing elicitation requests continue to work unchanged. The SEP reached Final status and is preserved as a record of the accepted design, with the current specification and changelog being authoritative.